Halfway through deploying a seat-tracking script for a chain of climbing gyms, a developer leaves the browser tab with his new credential open, meaning to paste the value somewhere after lunch. The credential is an Enterprise Admin API key, created in claude.ai so that the script can manage the company's Claude Enterprise organization.

Leaving it for later is risky because claude.ai displays the full secret a single time, right after creation. The value begins with `sk-ant-api01-`, which helps him confirm that he copied the start of the string. He should copy it at that moment and save it in the team's secrets manager, then have the script read it from there. The API settings page won't show the complete secret again on a later visit. If the value gets lost, the way forward is to create a new key, switch the script over, and delete the old one.